Ben, who maintains an open-source charting library, sent a small follow-up about a tooltip fix and watched Claude begin it as a separate piece of work. He would have preferred it to continue where the tooltip work was already happening, and he has started wording messages carefully to avoid a repeat.

Plain correction is the supported fix. Ben is using Projects in Claude Code, a public beta on Pro, Max, Ultra, Team, and Enterprise plans. Claude routes each message in the project conversation: it answers in place, starts a thread (a parallel session that does one task), or passes the work to an existing thread. When the routing differs from what you wanted, tell Claude. Ben can ask it to reuse an existing thread for follow-ups, or to answer in place instead of starting a thread.